To create a personal Claude API key limited to one workspace, you need to be a Workspace Developer, Workspace Limited Developer, or Workspace Admin there, or an organization developer who belongs to that workspace. Creating a legacy workspace key calls for one of those same three workspace roles. An organization admin meets either requirement in any workspace, because the Workspace Admin role comes with that position in all of them.